**No code restore** on a message in the Claude Code rewind menu means the message, sent while Claude was still working, has no checkpoint (restore point). You can still undo the edits Claude made after it. Run `/rewind`, select the prompt that started the turn, and choose **Restore code** or **Restore code and conversation**. Expect a wider undo: Claude's file edits from the entire turn are reverted, including those made before your message arrived.